**New to certificates here. How do I make the key pair for the Claude apps gateway's certificate login, and which file goes to the identity provider?**

One `openssl` command produces an unencrypted 2048-bit RSA key and a self-signed certificate valid for one year:

```bash
openssl req -x509 -newkey rsa:2048 -nodes -keyout idp-client.key -out idp-client.crt -days 365 -subj "/CN=claude-gateway"
```

You get `idp-client.key` and `idp-client.crt` in the current directory. Copy or mount both somewhere the Claude apps gateway can read them, for example `/etc/gateway/`.

Only the certificate, `idp-client.crt`, is uploaded to the gateway's app registration at the identity provider. Don't upload the private key. The gateway uses these files when `oidc.token_endpoint_auth_method` is `private_key_jwt`, which requires Claude Code v2.1.284 or later on the gateway server.